# Decision guide: web access and approvals for a Managed Agent

Two choices shape what a Claude Managed Agents agent can do with its tools: whether it reaches the web, and how paused tool calls get answered. The code names below are from the PHP SDK, version 1.0.0 or later, in the `Anthropic\Beta\Agents` namespace.

## Should `web_fetch` and `web_search` be on?

Look at the job as it has been described. If that description needs the web, set `enabled` to true on the tool concerned. If the job is general-purpose or open-ended, leave both off and tell the user how to switch them on. Disabling them takes two entries in the agent toolset's `configs` array, which holds per-tool settings:

```php
$configs = [
    BetaManagedAgentsWebFetchToolConfigParams::with(enabled: false),
    BetaManagedAgentsWebSearchToolConfigParams::with(enabled: false),
];
```

## Who answers when a call pauses?

The `auto` permission policy lets a tool call pause until the developer approves or rejects it. It is set as the toolset default:

```php
$defaultConfig = BetaManagedAgentsAgentToolsetDefaultConfigParams::with(
    permissionPolicy: BetaManagedAgentsAutoPolicy::with(),
);
```

Both values go into `BetaManagedAgentsAgentToolset20260401Params::with(defaultConfig: $defaultConfig, configs: $configs)`. The reply to a paused call comes from your application's loop over the session event stream.

| Situation | Reply to a paused call |
|---|---|
| Nobody is watching the run | `deny` |
| Code that would approve every paused call | Never do this; `allow` must not be the blanket answer |

Take a coding assistant that runs unattended with no web task in its description. It keeps both web tools disabled, and its event loop sends `deny` for any call that pauses.